Two organization-level configurations keep members from running Claude Code in the cloud. If the organization manages its own encryption keys through customer-managed encryption keys (CMEK), cloud sessions can't be started. If neither the `/web-setup` command for connecting GitHub nor any other cloud session feature can be used, another possible reason is that the organization has Zero Data Retention enabled, which excludes them all.